**Case Study: An Analytics Dashboard Brainstormed with Claude Fable 5**

**Situation.** According to Anthropic's July 16, 2026 article on Claude Fable 5, a data scientist at Anthropic brought an idea for a new analytics dashboard to Claude Cowork, the company's agentic AI system for knowledge work. The team was still figuring out what the dashboard should show.

**What the model did.** Claude Fable 5 could read the team's usage data during the conversation, so it knew which problems take weeks to get noticed. It ranked the metrics that would have caught those problems sooner.

**Outcome.** The data scientist finished the conversation with a shortlist of metrics worth adding and a clickable prototype.

**What the case illustrates.** Anthropic presents the story as an example of brainstorming in Claude Cowork, where the model has real material to think with. Claude Fable 5 can read shared files and use connected tools as the discussion unfolds, which lets it offer relevant suggestions. Anthropic says it picks up gaps while an idea can still be changed easily and surfaces directions the user had not thought of. If the task then starts in that same conversation, Claude Fable 5 already holds the agreed goal, the stated constraints and the decisions made along the way.

**How this extends to longer work.** Anthropic says Claude Fable 5 keeps applying a user's context, preferences and skills across a whole task, including one that takes days, whereas previous models may have lost track over long stretches and needed reminders. Good prompting, supplied context and skills that capture repeatable processes remain relevant, and Anthropic says Claude Fable 5 does even better when they are in place.